A payments company is writing an internal cheat sheet for teams that ask Claude for lengthy reconciliation write-ups. The first draft says "call `.stream()` and collect the result", and engineers in five languages reply that their SDK spells it differently.

Getting a complete `Message` from a streamed Messages API response takes two parts: a streaming call, which keeps the HTTP connection alive with server-sent events, and a message-accumulation helper, which collects all events into the `Message`. In five Anthropic SDKs the streaming call has a name other than `.stream()`:

| SDK | Streaming call | Accumulation helper |
|---|---|---|
| C# | `.CreateStreaming()` | `.Aggregate()` |
| Go | `.NewStreaming()` | `message.Accumulate()` |
| Java | `.createStreaming()` | `MessageAccumulator` |
| PHP | `->createStream()` | `MessageAccumulator` |
| Rust | `.create_stream()` | `.accumulate()` |

Java and PHP share the `MessageAccumulator` name, while their streaming calls differ.